When troubleshooting Workload Identity Federation for the Claude API, you may need to see exactly what Idira Secure Workload Access issues your workload. Do the inspection locally: inside the application container through `kubectl exec` on Kubernetes, or as the workload's own user on a VM or bare-metal host. Web-based decoders are off limits, since the thing being decoded can be exchanged for an Anthropic access token. That live credential is the JWT-SVID, the JWT holding the workload's SPIFFE ID.